**Q: Our AWS role has `bedrock:InvokeModel` and `bedrock:InvokeModelWithResponseStream`. That covers self-hosted Claude Managed Agents on Bedrock whichever API mode we pick, doesn't it?**

Those two actions go with only one mode. With the `bedrock` provider, `inference.api` (`CMA_INFERENCE__API`) selects the Amazon Bedrock API that carries model calls, and it takes two values:

- `invoke_model`, the default, goes with `bedrock:InvokeModel` and `bedrock:InvokeModelWithResponseStream`.
- `messages`, the Claude in Amazon Bedrock (`bedrock-mantle`) endpoint, needs `bedrock-mantle:CreateInference` on the server's AWS role in place of those two.

If you leave `inference.api` alone, the two actions that you listed match it. If you plan to set `messages`, grant `bedrock-mantle:CreateInference` to the role first. The same switch also changes the default model ID prefix from `us.anthropic.` to `anthropic.`.